Suppose a tool result should include the text of a Rust file, meant for both the user and the assistant, with priority 0.7 and a last-modified time. Under the Model Context Protocol (MCP) schema version 2026-07-28, the file's URI, MIME type and text are nested in `resource`, while the audience, priority and timestamp belong in `annotations` beside it rather than within it. The resulting block is an `EmbeddedResource`:

```json
{
  "type": "resource",
  "resource": {
    "uri": "file:///project/src/main.rs",
    "mimeType": "text/x-rust",
    "text": "fn main() {\n    println!(\"Hello world!\");\n}"
  },
  "annotations": {
    "audience": ["user", "assistant"],
    "priority": 0.7,
    "lastModified": "2025-05-03T14:30:00Z"
  }
}
```